Project instructions in Claude are directions, set in a Project, that Claude follows in each chat within that project. For contract work they can act as standing review rules. Two examples are "always flag unlimited liability clauses" and "prioritize payment terms in your analysis." With rules like these in place, each agreement reviewed in the project is checked against the same priorities.